**Fetching a Claude Managed Agents session gives me `active_seconds` in two places, and the numbers disagree. Bug?**

They measure different things, so a mismatch is legitimate. `usage.active_seconds` is the time during which at least one thread was running, and any overlap between concurrent threads is counted once. `stats.active_seconds` adds up the time of each thread separately.

Suppose two threads run over the same 10 seconds. That stretch contributes 10 to `usage.active_seconds`, since the overlap counts a single time, and 20 to `stats.active_seconds`, since both threads' time is summed.

Read the value under `usage` when you want to know how long the session had anything running. Read the one under `stats`, the session's timing statistics object, when you want total per-thread time.